After a job on a Linux server ran out of memory and was killed, an operations engineer finds empty files in the project that nobody created, and they survive every later run.

They are leftover mount points from Anthropic Sandbox Runtime (srt). To block writes to a `denyWrite` path that does not exist yet, an empty file or directory is put there for bubblewrap to mount over, and it is normally removed afterwards. A process that dies without an exit event (`SIGKILL`, OOM) cannot remove its mount points. Nothing removes them later, because they cannot be told apart from the user's own empty files or directories, or from the mount points of another process's sandbox that is still running. A later command binds such a path read-only and leaves it, so the engineer has to remove it himself.